`I[Feature]Event` and `I[Feature]CtrlEvent` are the two naming forms for event listener interfaces in the Zoom Windows Meeting SDK, according to the Zoom plugin's architecture guide in Anthropic's knowledge-work-plugins repository. In step 2 of the guide's pattern, the developer derives a C++ class from the feature's interface and must implement all of its pure virtual methods. Audio uses `IMeetingAudioCtrlEvent`:

```cpp
class MyAudioListener : public IMeetingAudioCtrlEvent {
    void onUserAudioStatusChange(IList<IUserAudioStatus*>* lstAudioStatusChange) override {
        // React to audio events
    }
    // ... implement all pure virtual methods
};
```